"Build responsive web layouts" is an article that Anthropic published on claude.com on October 10, 2025. It is listed under two products, Claude apps and Claude Code, and has a stated reading time of 11 minutes. The article first reviews how developers usually build layouts that adapt to different screen sizes, then explains how to use Claude for the job. Its subtitle reads: "Generate responsive designs that work across all devices, without the trial and error."